Eligibility for HIPAA readiness and for zero data retention both extend to Claude requests that skip up-front reasoning. The zero data retention status comes with a condition: Covered Models are subject to restrictions. The requests in question go to `/v1/messages` and carry a `thinking` object whose `type` is an off value that the chosen model accepts, either `"disabled"` or `"between_tools"`. Claude Platform calls this feature turning off thinking, and it is available on select models only.